Two status values report a failed household lookup in the MoneyGuide planning platform. `NOTHING FOUND`, with the searched surname named, means no household matched. `IDENTITY MISMATCH`, with what the subagent saw, means multiple households came back or the lone result was someone else's. The lookup uses the surname because, as the skill describes MoneyGuide, names are stored surname first and search matches from the beginning of the name. Both values are defined for this pull by the `/pre-meeting` skill of Anthropic's Claude for Financial Advisors plugin.